**Finishing a batch request that stopped partway through a turn**

One request inside a Claude Message Batch can stop before Claude has completed its turn, while the batch around it never enters a paused state. That unfinished turn isn't necessarily lost, because a subsequent batch can pick it up. The capability behind this is Resumable Messages, which is in beta under the `resumption-2026-10-08` header. It works per request, so the requests that can pause this way are the ones that have Resumable Messages enabled.